An administrator who wants a scheduled task's permission to exchange files with a managed MCP server to expire after, say, seven days sets `mcpScheduledTaskApprovalLifetimeDays` to `7` in Claude Desktop on 3P (19.56994.0 or later). With any value from `1` up, approval has to be given inside a run that the user starts; one given in another session is ignored. It applies to that one scheduled task, and `mcpPersistentAlwaysAllowEnabled` being `false` doesn't cut it short. Such a value has a wider effect too: in scheduled tasks, users can save approvals for other connector tools and for deleting files in a folder.